**Q: Our ERP's column names are odd. How does Claude for Manufacturing figure out that a file is a routing?**

The data-consolidate skill in Claude for Manufacturing recognizes routing and operation actuals files by header signature, because column names vary by ERP while their meaning does not. Matching ignores case and folds punctuation the way rung 3 of the skill's normalization ladder folds a key, where `PN-4471-B` and `PN_4471_B` compare as one form.

A routing must carry five things: a part number, an operation sequence (such as `op_seq`, `operation` or `oper no`), a work center or resource, a setup time, and a run time per unit. It usually also carries revision, operation description, a time unit column, an as-of or effective date, and an outside-processing flag.